Spring cleaning is under way at a conservation charity. A developer's script has already found a dozen abandoned plugins in the charity's Claude Enterprise organization, using a Compliance Access Key with `read:compliance_org_data`. The next step is to remove them and adjust how the remaining ones are installed, and he plans to reuse the same key.

That key can't do it. In the Plugins API, part of the Admin API, a Compliance Access Key reaches only the read endpoints, and only while the Compliance API is on. An Enterprise Admin API key with the `write:plugins` scope is the credential for all of these changes:

- creating, changing or deleting a plugin
- changing a plugin's installation settings
- changing a plugin marketplace's settings

He can keep the discovery step on the Compliance Access Key and run the removal step with an Enterprise Admin API key that has `write:plugins`.